When nobody is watching a task run, a draft can still be reviewed afterward, before anything goes out. That is why a new scheduled task in Claude Cowork should be prompted to draft rather than send. The user reads what each unattended run produced and builds confidence in the task over time. Letting a scheduled task send on the user's behalf should wait until they are confident it works as needed.